Log retention in a self-hosted Claude Managed Agents sandbox (beta) follows your policies and is carried out by you. Conversation content and tool outputs pass through your worker and stay in your environment. You are responsible for retaining, redacting or deleting that data. After session content has been delivered, Anthropic has no visibility into what the worker does with it.